**I'd like plain responses from Claude Opus 5 at `max` effort with no reasoning step. Can I combine those?**

That pairing falls outside the supported condition. Claude Opus 5 (`claude-opus-5`) uses adaptive thinking by default, and the Messages API setting that turns it off, `thinking: {"type": "disabled"}`, is sent at `high` effort or below. That means `low`, `medium` or `high` in `output_config`:

```json
"thinking": {"type": "disabled"},
"output_config": {"effort": "high"}
```

Claude Haiku 5.5 (`claude-haiku-5-5`) follows the same rule. Claude Sonnet 5 (`claude-sonnet-5`) also turns off its default thinking with the `disabled` type. Watch the similar name: on Claude Sonnet 5.5 (`claude-sonnet-5-5`), `disabled` returns a 400 error.